A backend developer at a logistics company saves an MCP server's token for her agent, then searches the API's reply for that token to confirm the save worked. It isn't there, and she assumes the call failed.

The call succeeded. In the Claude API's Managed Agents beta (header `anthropic-beta: managed-agents-2026-04-01`), credentials are stored in vaults, and POST `/v1/vaults/{vault_id}/credentials` creates one. It returns a `BetaManagedAgentsCredential` object, and sensitive fields are never returned in responses. She should instead look for `type` equal to `"vault_credential"` and a unique `id` that starts with `vcrd_`. These two fields look like this in a 200 response, with the other fields omitted:

```json
{
  "id": "vcrd_011CZkZEMt8gZan2iYPQfSkw",
  "type": "vault_credential"
}
```

The `id` is the value to record as the identifier of the new credential.